# Design note: storing Managed Agents thread records from Amazon Bedrock

This note plans a table for session threads returned by the Claude API's beta Managed Agents endpoints on Amazon Bedrock, such as Archive Session Thread.

**One row per thread.** A session consists of a single primary execution thread and any number of child threads, possibly none. The table therefore keys on the thread's `id` and stores `session_id` as a column that several rows can share.

**One ID format, two columns.** The pattern `^sthr_(local_)?01[1-9A-HJ-NP-Za-km-z]{22}$` governs both `id` and `parent_thread_id`. An example is `sthr_011CZkZVWa6oJjw1rgXZpnBt`. Validation must allow the optional `local_` segment after `sthr_`, and the `parent_thread_id` column must allow null.

**The agent snapshot.** Each thread embeds a `BetaManagedAgentsBedrockSessionThreadAgent` with `type: "agent"`. The scalar fields are `id`, `name`, `version`, `description` and `system`. The `version` number says which version of the agent the snapshot came from. `description` and the `system` prompt are null if unset. The structured fields are `model`, `mcp_servers`, `tools` and `skills`, the last being folders of skills with `{session_id}` already filled in.

**Usage columns.** The sample Archive Session Thread response shows these members of `usage`, which is null until the thread first runs:

- `input_tokens`, `output_tokens` and `cache_read_input_tokens`
- `cache_creation.ephemeral_5m_input_tokens` and `cache_creation.ephemeral_1h_input_tokens`
- `active_seconds`
- `list_cost.amount`, a string, and `list_cost.currency`
- `server_tool_use.web_search_requests` and `server_tool_use.web_fetch_requests`